A solo developer building a bookkeeping agent spends his evenings reading logs of everything it did, line by line, to judge whether a change helped. He asks a friend whether other teams lose this much time to review.

Outtake did. Early in the development of the Recon Agent, its long-running cyber investigator built on Claude, the team manually reviewed the agent's performance every time it ran. According to Anthropic's July 22, 2026 article, reading a 30-minute transcript of everything an agent did is brutal and doesn't scale. Jack Hayford, engineering lead for Outtake's agent platform, put the cost this way: "In modern agent development, evaluating the output is the most expensive step in the loop."

Outtake's way out was to turn those manual reviews into evals, meaning structured, graded checks that can be automated, so that an agent reads the transcript and scores the run.